An activity timeline built from Claude Managed Agents (beta) webhooks will show the wrong times if it uses the `webhook-timestamp` header. That header belongs to the delivery attempt: it is set at signing and regenerated on every retry, which keeps retried deliveries from failing the SDK's freshness check. For the moment the event itself happened, such as `2026-03-18T14:05:22Z`, take the value from the payload. Java and PHP expose it as `createdAt`, C# and Go as `CreatedAt`, and the JSON field is `created_at`.